**Q: A friend in another department has our ticket tracker hooked up to Claude and my team doesn't get it. Same Claude Enterprise organization. Is something broken?**

Probably not. You are most likely looking at the role gate, one of three gates that govern connectors, the links that give Claude access to other applications. The role gate determines whether a group's role includes a given connector. When it is closed for your group, other groups can have the connector while yours goes without. Since your friend has it, the connector is clearly available in the organization. You can't open the role gate yourself, because an Owner or Primary Owner sets it. To request the connector for your group, go through your organization's access owner.